**If a Claude API call fails in Python, do I get back an error object to inspect, or does something get thrown? I want one handler for both network trouble and bad responses.**

An exception gets raised. The Anthropic Python SDK raises a subclass of `anthropic.APIError` in two situations: when it can't connect to the API, and when the API returns an error response with a 4xx or 5xx status. Catching the shared base class covers both:

```python
import anthropic

client = anthropic.Anthropic()

try:
    client.messages.create(
        max_tokens=1024,
        messages=[{"role": "user", "content": "Hello, Claude"}],
        model="claude-opus-5-6",
    )
except anthropic.APIError as e:
    print(e)
```

To treat the cases differently, catch `APIConnectionError` for connection failures and `APIStatusError` for error responses.